**Decision guide: which control stops which plugin source in claude.ai**

Plugins reach members of a Claude Team or Enterprise organization by several routes, and each route has its own control in **Organization settings**.

| You want to stop | Use |
| :- | :- |
| New marketplaces from Git repositories you haven't approved | An allowlist, a blocklist, or both |
| Plugins from Anthropic's directory or a partner catalog | **Remove from organization** |
| Members uploading plugins | Turn off **User-created skills** or **Members can create plugins** |

**Lists for Git repositories.** By default no list exists. After one is set, every Git repository added as a marketplace in claude.ai is checked and refused unless the lists permit it, and appearing on both lists means refusal. The check skips Anthropic-built marketplaces (those under **Browse Anthropic sources**), marketplaces you had before setting or changing the lists, and uploaded plugins. The next two controls exist for the first and last of those gaps.

**Removal for catalogs.** Open **Marketplaces** and look for **Catalog** under a row's name, with **Managed by Anthropic** or **Managed by** a partner's name in the **Sync** column. Choose **Remove from organization** in the row menu, then confirm with **Remove** in **Remove source**. Members no longer see plugins from that catalog.

**Policy for uploads.** **User-created skills** is at **Organization settings > Plugins & skills > Policy**. Where **Policy** is a page of its own, use **Members can create plugins**. This control is broad. Turning it off removes all the plugin options from members' **Add** menu, uploads and the rest alike, and with **User-created skills** off, members also can't upload or create skills. For the Claude Code command line, the counterpart is managed settings.